**Attaching your gateway's CA to a tunnel with Terraform**

A gateway running in your network presents a server certificate, and that server certificate has to chain to a CA certificate attached to the tunnel. What gets attached is therefore the certificate authority's certificate, the one the gateway's certificate chains to. When you manage Anthropic resources as code with the Anthropic Terraform provider, which is in public beta, the resource that represents this attached CA certificate is `anthropic_beta_tunnel_certificate`.